Sitting at a terminal with an AWS access key, a secret key and a session token, Rosalind wants to remove one memory store from her startup's Amazon Bedrock setup. She has started writing her own request-signing code and suspects there is a shorter way.

There is. Anthropic's example for the Claude API's beta Delete a Memory Store endpoint on Amazon Bedrock authenticates with AWS Signature Version 4 and lets curl do the signing:

```bash
--aws-sigv4 "aws:amz:$AWS_REGION:bedrock" \
--user "$AWS_ACCESS_KEY_ID:$AWS_SECRET_ACCESS_KEY" \
-H "x-amz-security-token: $AWS_SESSION_TOKEN"
```

The `--aws-sigv4` option carries the region and ends in `bedrock`. The `--user` option joins the access key ID and secret key with a colon, and the session token travels in the `x-amz-security-token` header. Rosalind adds these lines to her call to `DELETE /anthropic/v1/memory_stores/{memory_store_id}`, knowing the removal can't be undone.